Torque values quoted by a car-repair shop's assistant suddenly disagree with the master table. The table is a `read_only` memory store on Claude Managed Agents (beta), served in a self-hosted sandbox, and the agent had edited the local file with a `bash` command. The developer waits for the file to correct itself.

It usually won't. The worker, which runs tools and syncs the store, does not restore a changed file on its own, and later tool calls keep reading the altered values for as long as it serves that session. The exception is a new version of that file arriving in the store during that time, which the next sync writes over the local file.

To rule out local changes, disable the `bash` tool for that agent, and give it no custom tools or MCP servers that write to the sandbox's filesystem.